**Design note: saying which thing is meant**

A number of changes in Claude Code 2.1.334 (December 1, 2026) concerned identification: which model, which agent, which repository. This note compares four of them.

*Which Bedrock model.* An application inference profile on Bedrock is identified by an ARN. In the new look of Claude Code in VS Code, the model menu began presenting such an ARN as a model family or a short ID. The full value was not removed; it appeared in the tooltip.

*Which agent.* Also in the new look, an agent's row started to carry the agent's name and task. The agent map kept the latest step of each working agent visible while folding the steps before it, and the card of a finished agent held its report.

*Which repository.* For cloud sessions with several repositories in Claude Code on the web, the Changes pane named the repository and offered a way to switch it. Comments left on a diff usually passed the repository on to Claude.

*Which model was refused.* The Claude apps gateway added the model to the audit rows of some refused requests. The same improvement trimmed other log output: warnings were fewer when Postgres or an upstream was down, and a client disconnecting before the reply started caused no warning.

Two of these changes were partial. Diff comments identified the repository "usually", and the model appeared for "some" refused requests. The two VS Code changes were limited to the new look, and the ARN display applied on Bedrock.